**Contents of a repository skill directory**

A repository skill directory in Claude Managed Agents (beta `managed-agents-2026-04-01`) can hold more than `SKILL.md`. Reference files and scripts may sit beside it. The `cookbook-audit` skill shows all three kinds of file: `SKILL.md` has the frontmatter and instructions, `style_guide.md` is a reference file that the instructions point at, and `validate_notebook.py` is a script that the instructions run. Such skills are discovered from GitHub repositories mounted on Anthropic-hosted `anthropic_cloud` environments.

```
.claude/skills/cookbook-audit/
├── SKILL.md
├── style_guide.md
└── validate_notebook.py
```